**When TypeScript developers got an Anthropic SDK for Foundry**

Developers working with Foundry in TypeScript can date Anthropic's SDK for it to 2025-11-18. The Anthropic TypeScript SDK repository already had Amazon Bedrock and Vertex features by then, such as `skipAuth` for Bedrock (0.51.0) and the Vertex global endpoint (0.58.0). Release 0.70.0, published that day, introduced the addition known as the Foundry SDK.